**Tracing four statements: a Files API download in C#**

This complete program saves a file from the Claude Files API to disk as `output.csv`. It calls `client.Files` without a beta header, because the API is out of beta. That requires version 12.41.0 or later of the Anthropic C# SDK, and older code that still sends `files-api-2025-04-14` should move off it.

```csharp
using System.IO;
using Anthropic;

AnthropicClient client = new();

using var download = await client.Files.Download("file_011CNha8iCJcU1wXNR6q4V8w");
await using Stream body = await download.ReadAsStream();
await using FileStream target = File.Create("output.csv");
await body.CopyToAsync(target);
```

| Statement | What it produces | How it is disposed |
|---|---|---|
| `client.Files.Download(...)` | `download`, an `HttpResponse` | `using var` |
| `download.ReadAsStream()` | `body`, a `Stream` of the content | `await using` |
| `File.Create("output.csv")` | `target`, a `FileStream` | `await using` |
| `body.CopyToAsync(target)` | the copied content on disk | nothing new to dispose |

After the first statement, the program holds a response and hasn't yet chosen how to read it. The second statement makes that choice. `HttpResponse` offers two readers, and this program picks `ReadAsStream()` because the destination is another stream. A program that wanted the content in a string variable would call `ReadAsString()` instead and would have no use for `target`.

Three disposable objects exist by the time the copy runs, and each was declared with a disposing keyword: plain `using` for the response and `await using` for the two streams. Only two namespaces are imported, `System.IO` and `Anthropic`.